Enterprise Frontier Safeguards (EFS), the beta Zero Data Retention offering for eligible organizations using Claude's most capable models, comes at no charge from Anthropic. Turning it on leaves model behavior, API pricing, and rate limits unchanged. Because EFS writes to a bucket you own, your cloud provider bills you for that storage in the usual way, including reads, writes, and data egress.